**Q: How should a new toolset failure be thrown in anthropic-sdk-typescript? I was about to write a helper function that builds a `ToolError`.**

Give the failure its own class. In anthropic-sdk-typescript, each SDK-defined toolset failure has a subclass in `src/lib/internal/toolsets/errors.ts`. The repository's REVIEW.md has reviewers report a new SDK-defined toolset failure as Important in two situations: when it is thrown as a plain `ToolError` or `ToolsetUsageError`, and when it is built by a helper function instead of its own class. The helper you describe falls under the second case.